The Claude in Chrome side panel runs as a Claude Cowork session, subject to the user's plan. Max, Ultra, and Team plans have it. Pro plans get it as the rollout reaches each user. On Enterprise plans, an owner or admin must enable both Claude in Chrome and Cowork in the cloud for the organization. Until that happens, the Enterprise side panel uses the classic experience, and a user who sees the classic side panel should contact their admin.